A briefing pack ahead of every client meeting is the job that Anthropic's anthropics/financial-services repository on GitHub assigns to one of its agents. That agent ships in two forms built from the same source. One is a Cowork plugin, and the other is a Managed Agent cookbook for `POST /v1/agents`, kept in the directory `managed-agent-cookbooks/meeting-prep-agent`. Both forms carry the name `meeting-prep-agent`, the Meeting Prep Agent.